Before Claude Cowork can cluster customer feedback stored in local files, the material is gathered in one location. A product manager might place `nps-verbatims-q2.csv`, `zendesk-export-feedback.csv`, `sales-call-snippets.md` and six interview transcripts into a single folder such as `Product / voc-q2` on their computer. Pointing Claude at it makes it the working folder, which supplies the inputs and also receives the Voice of Customer brief that Claude writes.